**We have some Anthropic RBAC groups that an admin made by hand and others that our identity provider pushed in. I believe Terraform can tell me which kind a given group is. Am I remembering that right?**

You are. The `anthropic_rbac_group` data source in the Anthropic Terraform provider (`anthropics/anthropic`, public beta) has a read-only String attribute, `source_type`, that records how the RBAC (role-based access control) Group was created. It has two available values:

- `"direct"` marks a group that was created directly, for example in the organization's admin settings.
- `"scim"` marks a group that was provisioned by the identity provider.

A group that an admin created in the admin settings reports `"direct"`, and one provisioned by your identity provider reports `"scim"`.